**Q: What kind of key do I need to list Connector Request Blocks through the Claude API?**

The List Connector Request Blocks endpoint (`GET /v1/organizations/connector_request_blocks`) returns the blocks that stop members from requesting particular directory connectors in claude.ai. It accepts either of these credentials:

- An Admin API key with the `read:connectors` scope or the `read:org_audit` scope.
- A Compliance Access Key with the `read:compliance_org_data` scope.

One condition applies to the second option: `read:compliance_org_data` is accepted only while the Compliance API is enabled. The endpoint is part of the Connectors API, which is in beta and open only to Claude Enterprise organizations, so the key's scope alone doesn't grant access for other kinds of organization.